A game narrative designer opens a blank document titled "my rules for AI" and stalls. His first draft runs to pages of opinion with no structure, and he cannot tell what such a document has to settle.

Claude Academy's AI Fluency for Creative Work course gives him a frame. In its "Putting It All Together" lesson, three questions anchor a personal AI use policy, the written record of his decisions about AI in his own practice:

1. Where does AI fit, and where does it not?
2. What does he disclose, and to whom?
3. When will he revisit the policy?

He answers the first across his modes of work, the second by setting disclosure commitments for each audience, and the third by naming the triggers that will make him reopen the document.